**Q: Quick worry: my agent looks things up in a knowledge base early on, like refund timelines. Once the history gets compacted and those search results are gone, is what it learned gone too?**

The full search results are discarded, but in the November 24, 2025 Claude Cookbook tutorial "Automatic context compaction", useful facts survived in the summary. That run used SDK-based compaction, which replaces history with a summary, through `compaction_control` on the beta `client.beta.messages.tool_runner` in the Anthropic Python SDK (0.74.1 or later).

Its summary had a dedicated part titled "Key Knowledge Base Info Learned". There it noted that password reset links expire in 1 hour and that refunds take 5-7 business days, both facts from the example's knowledge base. They stayed available for later tickets even though the original search output was no longer in context.

Opus 4.6 users are recommended to use server-side compaction.